"Which number do I type in?" asks the part-time developer at a print shop whose order-intake bot calls the Claude Messages API. He wants the API key to work only from the shop, and the shop's computer reports an address starting with `10.`.

That address is the wrong one for IP allowlisting, the beta feature that limits a Claude organization to trusted IP ranges. Anthropic compares each covered request's public IP address with the list, so entries must be the addresses that traffic leaves the network from. Private ranges such as `10.0.0.0/8` don't belong on it.

Once he has the shop's public address, he can write it in any of these forms:

- A single address, such as `203.0.113.5`
- An IPv4 CIDR range, such as `203.0.113.0/24`
- An IPv6 CIDR range, such as `2001:db8::/32`

Both IPv4 and IPv6 are accepted.